**`client.beta().skills()` in the Anthropic Rust SDK**

`client.beta().skills()` is the beta skills client in the Anthropic Rust SDK, and it has four methods. `create(SkillCreateParams)` sends `POST /v1/skills`, and `retrieve(SkillRetrieveParams)` sends `GET /v1/skills/{skill_id}`; awaiting either returns `BetaSkill`. `list(SkillListParams)` sends `GET /v1/skills` and returns `Page<BetaSkill>`. `delete(SkillDeleteParams)` sends `DELETE /v1/skills/{skill_id}` and returns `BetaDeletedSkill`. No update method exists on this client.

```rust
// params: SkillCreateParams
client.beta().skills().create(params).await
// returns BetaSkill
```